**Decision Guide: Does Airwallex AgentOS Match Your Task?**

Airwallex AgentOS appears in the Claude plugin marketplace. The questions below compare a planned use with what the plugin's listing claims.

**Does the work concern an Airwallex account?** The listing describes AgentOS as a way to bring Airwallex's global financial infrastructure to Claude, and the actions it describes run across the user's own Airwallex account.

**Do you want to give instructions in everyday wording?** Plain language is the mode of use that the listing presents: the user orchestrates account actions by describing them.

**Does the job resemble one of the listed examples?** Compare your starting point with the three sample tasks:

| Starting point | Example task in the listing |
|---|---|
| You have a purchase order (PO) | Set up invoices from it |
| You have invoices | Onboard suppliers from them |
| You have a question about cash | Check the current cash position across currencies |

These are given as examples, so the table should not be read as the complete set of supported actions.

**Are you looking for finance Skills that are already built?** AgentOS ships pre-built finance Skills in a bundle with MCP (Model Context Protocol) servers.

**Do you need a link between your agent and Airwallex?** The listing assigns that role to a public CLI (command-line interface), stating: "A public CLI connects your agent to Airwallex's capabilities."

When the answers to these questions are yes, the planned use lines up with how the Airwallex AgentOS listing describes the plugin.